Recurring subscriptions and their costs can be followed from billing emails in the design proposed for the anthropics/claude-agent-sdk-demos email agent, where `billing-email-listener.ts` detects those emails. The state starts as `{ subscriptions: [], totalMonthly: 0, totalYearly: 0 }`. Marking a subscription as cancelled is the job of `unsubscribe.ts`, a cost change goes through `update-subscription-cost.ts`, and a manual entry uses `add-subscription.ts`. The UI State and Components Specification, a design spec with TypeScript examples, names this use case the Subscription Manager and gives it the state ID `subscription_manager`.